A report agent that should stop running on its cron schedule until next quarter calls for a reversible stop, which Claude Managed Agents (beta) provides by pausing the scheduled deployment. A report that will never be produced again can be shut down permanently. In that case the schedule ends and no later modification of the deployment is possible. This terminal operation is archive, and the Python SDK exposes it as `client.beta.deployments.archive(deployment.id)`, alongside `client.beta.deployments.pause(deployment.id)` for the temporary case.